Binding a Kubernetes service account to a Google service account is optional for Google Kubernetes Engine (GKE) pods that federate to the Claude API. Pods can take a token from a projected `serviceAccountToken` volume and follow the Kubernetes pattern of Workload Identity Federation (WIF) instead. On that path the issuer is not `accounts.google.com` but the cluster-specific OpenID Connect (OIDC) issuer, `https://container.googleapis.com/v1/projects/PROJECT/locations/REGION/clusters/CLUSTER`.